**Q: Can I block Claude Science app imports into our org for now? Is it reversible?**

Yes to both, with one deadline. As an admin, turn off **Allow members to add previous Claude Science app work** in **Organization settings > Claude Science**. Members then can't add work from the standalone Claude Science app to your organization in Claude. Nothing gets moved or removed by this: the work stays where it is, and members can add it later if you turn the setting on.

The deadline affects organizations with HIPAA compliance enabled, which can't add work after March 31, 2027. While adding is blocked, ask members to keep their own copies of the files and chats they need.